**Can I parse the approver of a connector request with the same code I use for the requester?**

You can when an organization member made the decision. In the Claude API's List Connector Request Requesters response, `resolved_by` shows who decided the request, and for a member it has the same `user_actor` shape as the `actor` field that identifies the requester:

```json
"resolved_by": {
  "email_address": "email_address",
  "name": "name",
  "type": "user_actor",
  "user_id": "user_id"
}
```

Handle two other cases as well. `resolved_by` can be null, and it can be a `BetaConnectorAPIActor` object, which identifies an Admin API key by its ID. The endpoint is in beta (`anthropic-beta: ce-connectors-2026-09-16`) and is open to Claude Enterprise organizations only, excluding those with HIPAA readiness enabled.